On the morning after provisioning managed connector credentials for a new team, an administrator compares two reports for the same day. The per-person one has authentication numbers filled in, while the per-product one shows null. Both come from the Claude API's Get Connector Usage endpoint (Claude Enterprise plan, `read:analytics` scope).

```
GET /v1/organizations/analytics/connectors?date=2026-07-20&group_by[]=user_id
GET /v1/organizations/analytics/connectors?date=2026-07-20&group_by[]=product
```

Managed-token mint events can explain the difference. A mint event is a managed credential being provisioned for a user's use of a connector, and it carries user attribution but not surface attribution. It counts as observed auth activity on `user_id` and `rbac_group_id` cuts, attributed to the user the credential was provisioned for. It never counts on a cut that groups or filters by `product`. Since `managed_auth_distinct_user_count` and `individual_auth_distinct_user_count` stay null when neither credentialed requests nor mint events were observed, she should check provisioning activity by user or RBAC group.